A veterinary clinic chain on Claude Enterprise passes its Claude bill on to each clinic. The developer of its billing tool can attribute shared claude.ai projects easily enough, but front-desk staff draft appointment notes in standalone chats, and she has been splitting that spend evenly across clinics by hand.

Chat and session tags fit this case. They label work done outside claude.ai projects, in chats and in Claude Code and Cowork sessions, and a Usage and Cost Analytics API report can count that work together with the projects. They are meant for organizations that charge costs back to departments or clients when some of the work isn't in a project. She would group the cost report by `tags.claude_apps[cost_code]`, using her own tag key in place of `cost_code`.

She should confirm eligibility first, because these reports are in beta for eligible Claude Enterprise organizations.